An unfunded trust surfaces as an item the estate plan intends that has no matching account, something easy to lose when comparing inline. Listing such items is part of what the titling-compare subagent delivers in Claude for Financial Advisors, together with a comparison table and mismatches sorted into High, Medium and Low. Calling a mismatch legally deficient or proposing a remedy is outside its bounds. Ordering within each tier, by dollar size and consequence, is left to Step 6 of the estate-and-tax-brief skill.